A student juggling coursework and other activities can ask an AI study buddy, "Gather information from me about my various commitments so I can effectively plan out coursework and other activities I need to complete/attend." One facing a single assignment can say, "Help me test my understanding of this assignment brief so I am sure I understand what is expected of me." These are the general planning and specific assignment planning protocols in the AI Fluency for Students course on Claude Academy.